**`/claude-api customer-zdr-eligibility` isn't working in Claude Code. Why?**

Look at how Claude Code is running. This prompt, which has Claude Code write the check for which of your end customers are eligible for zero data retention (ZDR) on Claude Platform, doesn't work in three setups:

- Claude Code runs through a cloud platform.
- Claude Code runs through a Claude apps gateway.
- Telemetry is off.

Any one of them is enough to stop it. If none applies, confirm that you ran `claude update` beforehand and that you're running the prompt in the repository that builds your requests.